**Decision guide: programmatic access or manual provisioning for an MCP tunnel on Kubernetes**

The Anthropic Helm chart for MCP tunnels on Claude Platform (research preview) supports two ways of getting credentials. Both need a Kubernetes cluster that you can deploy to with `helm` and `kubectl`. Both also need outbound connectivity from the cluster to `api.anthropic.com` on 443 TCP and to the tunnel edge on 7844, over TCP and UDP.

*Choose programmatic access when you can create a Workload Identity Federation rule.* This is the recommended option. Given a rule scoped to `workspace:manage_tunnels`, the chart's setup component trades the cluster's projected ServiceAccount token through that rule, retrieves the tunnel token, creates the certificate authority (CA) and server certificate, registers the CA with Anthropic, and saves everything in a Secret. No secret passes through your hands.

A second choice follows on this path, made with `tunnel.id` in `values.yaml`:

- Leave it as `""` and the setup hook creates a tunnel during install.
- Fill in the `tnl_...` ID of a tunnel made in the Claude Console and the chart attaches to that one.

*Choose manual provisioning when you are skipping programmatic access.* The starting point is always a tunnel created in the Console, and you need three things from it: the ID, the tunnel token and the tunnel domain. The certificate work falls to you. You generate a CA and a server certificate, register the CA in the Console, and deliver the credentials to the cluster as Secrets. This path adds one tool to the list, `openssl` at version 1.1.1 or later.